**`project_sharing_enabled` and `public_projects_enabled`**

The Claude Compliance API endpoint `GET /v1/compliance/organizations/{organization_id}/settings` returns two Boolean entries about sharing projects. `project_sharing_enabled` matches the admin setting "Share projects" and reports whether members can share projects. `public_projects_enabled` matches "Public projects" and reports whether members can share projects with everyone in the organization. In this context, public refers to the organization's members.